**What states can a region's encryption key be in? I'm writing a switch statement.**

There are five, given by `type` in each entry of the `cmek` control's `status` map. They belong to Google-managed data controls, the beta Claude API settings for Claude on Google Cloud's Agent Platform, where `cmek` is the customer-managed encryption key control.

- `not_configured`: no key is set for the region.
- `pending`: the region is validating the configured key, or the key has passed validation and the region has not started applying it.
- `active`: the key passed validation and the region applies it.
- `failed`: the region stopped retrying validation before the key passed.
- `suspended`: Anthropic withdrew or paused its approval of customer-managed keys for the profile.

A key that has already passed validation can still show `pending`.